Missing required fields and mistyped API keys or credentials are worth checking when tools fail to show up in Claude Desktop, and a restart of the app refreshes its extension registry. The fields are reviewed by clicking the extension under Settings > Extensions. With configuration trouble, file paths, where applicable, should lead to directories that exist and that the user can access. These steps apply to a desktop extension, a local Model Context Protocol (MCP) server package, that looks installed but offers no tools.